**How long does the last memory sync get?**

*If my agent writes a big batch of memories right before it finishes, will the worker keep going until they're all uploaded?*

Not indefinitely. A self-hosted Claude Managed Agents (beta) worker runs a final sync that can take up to 60 seconds, and changes that haven't been uploaded by then are lost. After that, the worker removes the store directories it created, so the local copies go too. Two things trigger this final sync: the session ending, or the session staying idle for the worker's idle limit. That limit is 60 seconds by default and can be changed. Keep the two numbers apart: one is how long the worker waits on an idle session, and the other caps the final sync.